New hires at a marketing agency say the option for Claude to join their meetings automatically comes already ticked, while older staff don't remember that. The onboarding coordinator wants to update her guide and needs to know when the behavior changed.

An administrator can trace it in the Claude Compliance API. `GET /v1/compliance/activities` returns `ClaudeOrganizationSettingsUpdated` activities, and an entry in the `updates` array with the type `claude_meetings_auto_join_default_enabled` records a change to whether Auto-join in Claude Meetings is preselected and offered. The setting concerns members who have not chosen yet.

The entry's `previous_value` and `current_value` give the state before and after the change. Each is optional and holds a boolean or null. The surrounding activity's optional `created_at` field supplies the timing for the coordinator's guide.